For asset-liability management (ALM) and balance-sheet calculations, pyvar has a set of 33 functions that can be run on the live pyvar.com API. The Claude marketplace at claude.com lists a plugin whose skill is described as running those 33 functions. That plugin is called Pyvar Alm, and the one skill shown under its "What's included" heading is `pyvar-alm`.